The `/memories` directory is where Claude, working through the Claude API, can write context in one session and read it back in a later one. An agent on a multi-day task could record its progress there and pick it up the next time it starts. The developer implements the storage backend that holds the directory's contents, because the tool involved runs on the client side. Anthropic provides it under the name memory tool.